The Tray.ai plugin for Claude lets users build and automate workflows across several areas of business work. Its listing in the Claude marketplace names five of them: marketing leads, sales opportunities, orders, renewals and reporting. The list ends with "and more", so those five areas are examples and do not mark the limit of what the plugin covers.